**`ping -c 2 -W 2` in the `worker` container: three possible outcomes**

`ping -c 2 -W 2`, run in the `worker` container of one sandbox pod against a second sandbox pod, is the ping check for self-hosted Claude Managed Agents on Kubernetes:

```bash
kubectl -n cma exec <first-pod-name> -c worker -- ping -c 2 -W 2 <second-pod-address>
```

- **`100% packet loss`:** Pings are blocked and the check is complete.
- **An answer:** Pings get through, and you must block them on the sandbox nodes.
- **Any other error:** Nothing has been proven. Fix the error and test again.